The founder of a small design studio finds illustrations from her website on someone else's merchandise. A freelancer drew them years ago, so her lawyer first needs to work out who is entitled to complain. The copyright mode of the infringement-triage skill, part of the ip-legal plugin in anthropics/claude-for-legal, begins with that question. It tells Claude to check whether the claimant is the owner or an exclusive licensee with standing, and to flag work-for-hire issues, joint authorship, assignments and termination rights. The output flags the factors and gives the fair-use balance with the words "the triage does not conclude". It adds threshold notes on ownership, registration and safe harbor, then suggests routing according to the enforcement posture in the practice profile. The lawyer reviews these flags and decides what to do.